To help his search find orphaned code fragments, a game studio's tools programmer has been typing a short note above each snippet by hand, saying which module it belongs to. With thousands of snippets, he cannot keep up.

Contextual Embeddings formalize what he is doing. They are a Contextual Retrieval technique for Retrieval Augmented Generation (RAG) systems, presented in the Claude Cookbook guide "Enhancing RAG with contextual retrieval," published September 13, 2024. The order of steps matters: relevant context is attached to each chunk of a document first, and only then is the chunk embedded into a vector. Each embedded chunk ends up higher in quality, so retrieval becomes more accurate and the whole system performs better. In the guide's Python notebook, Claude writes those contextual descriptions through the `anthropic` client, with the model set to `claude-haiku-4-5`.